**Where chats and comments go after a Claude Design project moves**

Someone who moves a project from standalone Claude Design to Claude will find most of its sharing preserved, but its old chats and comments won't be in Claude. They remain readable at claude.ai/design until that site closes on December 14, 2026. The place holding them is the project's read-only standalone copy. Nobody can edit it once the move is done, and there's no way to reverse that.